**I've been finding out whether a Claude model takes `disabled` or `between_tools` by sending a request and catching the error. Is there a cleaner way?**

Yes. The Models API publishes this under `capabilities.thinking.types`, so you can look before you send anything to the Messages API. With the Anthropic Python SDK:

```python
client = anthropic.Anthropic()

model = client.models.retrieve("claude-haiku-5-5")

if model.capabilities:
    types = model.capabilities.thinking.types
    print("disabled:", types.disabled.supported)
    print("between_tools:", types.between_tools.supported)
```

Keep the `if model.capabilities` guard so that you only read the types when capabilities are present. Both `disabled` and `between_tools` are values of `thinking.type` that turn off up-front thinking, and a model accepts one of them or neither. The error you've been catching is a 400, returned whenever the value you send has `supported` set to `false`.